A goal-based loop is one of four Claude Code loop types summarized in the June 30, 2026 article "Loop engineering: Getting started with loops." In it you hand off the stop condition. The article says to use it when you know what done looks like and to reach for the `/goal` command, for example:

```
/goal get the homepage Lighthouse score to 90 or above, stop after 5 tries.
```